In Anthropic's `cma-sandboxes` Helm chart for Claude Managed Agents (beta), the dispatcher polls the environment's work queue and assigns each session a pod of its own on your Kubernetes cluster. Every message in a session reaches that session's sandbox. The dispatcher is also the sole holder of the environment key. Sandbox pods never have it; they run under gVisor, behind the chart's network policies, each with a separate filesystem and resource limits.